# Troubleshooting guide: a plugin's row never reached Claude Code's analytics ingest

Claude Code's built-in `telemetry` mod can stop a plugin's row at several points. Work through these questions.

**Is the caller allowed?** The mod's gate reads `tier`, `isOfficial` and `pluginId` from `next.origin`, the host's stamp of the plugin that raised the call. Only built-in plugins and installed ones the host holds as official are served. Other plugins, installed by a person or listed by an administrator, get a refusal with a reason.

**Is a key misspelled?** Property keys are lowercase tokens or camelCase or PascalCase words of letters and `_`, such as `costUSD`. One abbreviation of up to four letters is allowed, and one number of up to two digits after a lowercase letter. Other capitalised text is refused, as is `pluginId` or a repeated key in any case.

**Are analytics off?** Nothing is sent under `DISABLE_TELEMETRY`, `CLAUDE_CODE_DISABLE_NONESSENTIAL_TRAFFIC` or `DO_NOT_TRACK`, in a test run, on a third-party provider such as Bedrock, Vertex or Foundry that the host does not manage, on a cloud gateway, or on a deployment with its own OAuth URL.

**Is the row still waiting?** Rows leave in batches, one POST each: a few seconds after the first row was queued, immediately once a hundred wait, and at session end.

**Was there a credential?** Every batch resolves the session's own credential with `$.session.authorize()`. Without a first-party credential, the batch is dropped.

**Did the ingest refuse?** After a server error, a timeout or a rate limit the mod tries once more, and a second refusal drops the batch.

For the last two questions, read the debug log, where each batch outcome is one line.